**About six months from onboarding to active use**

About six months passed between onboarding and active use in a pilot that tested whether Claude could efficiently generate high-quality visualizations from inconsistently formatted health facility data. Staff in the pilot loaded aggregate facility data from Excel files into an offline HTML dashboard, with no connectivity or coding needed. The six-month figure, reported in Anthropic's customer story, refers to the Claude Enterprise health data visualization pilot that the International Rescue Committee ran in Burkina Faso.